A university lab manager wants every workstation on the same Claude Code version until the semester ends, so that course handouts match what students see. He set `DISABLE_AUTOUPDATER`, yet a few students ran the update command themselves and the machines drifted apart.

The stricter control is the `DISABLE_UPDATES` environment variable, added in Claude Code 2.1.118 on April 23, 2026. It completely blocked all update paths, including a manual `claude update`, which made it stricter than `DISABLE_AUTOUPDATER`.

He should first bring the workstations to the version he wants, which must be 2.1.118 or later for the variable to exist, and then set `DISABLE_UPDATES` in each machine's environment. The block covers his own manual updates too, so `claude update` stays unavailable while the variable is in effect. Running `claude --version` confirms what each workstation has installed.